Kwame is writing a thin HTTP wrapper for his logistics company's internal tools, and one function stops a running bulk job on Claude. He has to decide which request headers the function should let callers pass and which ones it should insist on.

The beta Cancel a Message Batch endpoint of the Claude API, `POST /v1/messages/batches/{message_batch_id}/cancel`, lists three headers, all optional:

- `anthropic-version`, a string, for example `2026-10-21`
- `anthropic-beta`, an array of AnthropicBeta values
- `anthropic-workspace-id`, a string

Kwame can make all three optional arguments. The batch itself is identified in the URL, through the string path parameter `message_batch_id`, so that value belongs in the path and has no header of its own among these three.